Code with Claude San Francisco was an Anthropic event held on May 6, 2026, in San Francisco, CA. Its program opened with a keynote given by six Anthropic speakers and included sessions on Claude Code and Claude Managed Agents, along with talks featuring speakers from GitHub and Asana. The event has since concluded, and its page on claude.com now offers recordings of the sessions.